**The "how ready is your team?" exercise**

The organizational checklist lesson in Claude Academy's course "Building Effective Human-Agent Teams" includes an exercise titled "Try it: how ready is your team?" The learner rates five statements about their team's readiness for multiplayer AI, in which AI agents join the team's work. Those ratings build a prompt, and the learner can take that prompt to Claude to turn the team's gaps into a plan.